Archiving a session and deleting it are two different requests in the Claude platform's beta Sessions API. To delete, a client sends `DELETE /v1/sessions/{session_id}`. To archive, it switches the method to `POST` and appends `/archive` to that same path, which reaches the endpoint that the API reference names Archive Session.

```
POST /v1/sessions/{session_id}/archive
```